**So with automatic continue, Claude Code will finish my task unattended after the limit resets, no approvals needed, right?**

Don't count on that. Automatic continue (Claude Code v2.1.234 or later, on by default in interactive sessions signed in with a claude.ai subscription) resumes a task after a usage limit reset, but it doesn't change how permissions work. Claude Code asks for them just as it normally would, so you may return to find the resumed task paused at a permission prompt, waiting on your answer.

The task may also run into the usage limit a second time. In that case a new wait begins. This doesn't repeat forever: automatic continue stops after three automatic continuations.